**Should I crop charts out of a PDF before sending it to Claude?**

*My understanding is that Claude only sees a PDF's extracted text. Our annual report shows quarterly revenue only in a bar chart, so I planned to export every chart as a separate image.*

You can skip that step, because Claude receives more than the text. For each page of a PDF, the Claude API gives Claude two things: an image of the page and the page's text as a string. Claude therefore answers questions about a PDF's charts and diagrams as well as its words.

Send the whole report in a document block, which is a content block with `type` set to `"document"`, and follow it with a text block asking which quarter had the highest revenue. The bar chart reaches Claude as part of the page image.